On a new device, a user of Claude Desktop on third-party (3P) has to re-add any design system (a folder of brand colors, type, logos, and rules) that they had added on the old computer, since neither transfer mechanism carries it. Designs and decks themselves can come along, given a recent enough version. The minimum is 18.19841.0 for a Claude Desktop export and 7.37095.0 for the automatic import of earlier third-party sessions.